**Is there a complete, final list of the headers and body fields Claude Code sends? I want to hard-code it in our LLM gateway.**

Don't build on a fixed list, because the set keeps changing. A gateway serving Claude Code should regard both the request headers and the request body fields as open lists. Claude Code picks up capabilities from release to release, and each one shows up on the wire as a new value in the `anthropic-beta` header, a new field in the request body, or, less often, a new header beginning with `anthropic-` or `x-claude-code-`.

Whatever you capture from today's traffic describes only the current release. If your upstream uses the Anthropic format, let `anthropic-*` headers and body fields through unchanged instead of enumerating them.